**Code review: a TypeScript tool runner loop ported from Python**

The change under review moves an agent from the Python SDK to the TypeScript SDK, both using the beta Claude tool runner with `claude-opus-5-6`. The Python original raised the token budget on each pass:

```python
for message in runner:
    runner.set_messages_params(lambda params: {**params, "max_tokens": 2048})
```

The port reads:

```typescript
for await (const message of runner) {
  runner.setMessagesParams((params) => ({ ...params, max_tokens: 2048 }));
}
```

**Comment 1: the behavior differs.** In Python, `set_messages_params()` changed `max_tokens` while the runner kept appending assistant messages and tool results. The TypeScript call marks state as modified, so every turn here is dropped. Restrict it to truncation: test `message.stop_reason === "max_tokens"`, `break` once `runner.params.max_tokens` reaches a ceiling you define, and otherwise set a doubled value. The cut-off message isn't appended, and the same turn is retried with more room.

**Comment 2: schema failures.** On models later than Claude 5.5, `schema_enforcement_failed` can signal the rare response that doesn't match its schema. The runner exits there unless your code changes the messages in that turn, and a JSON output format can produce a parse error instead. Don't pass the failed turn back as the last message via `pushMessages()` or `setMessagesParams()`, because the TypeScript runner, like the PHP one, would then run its tool calls.

**Comment 3: eager tools.** Keep `runToolsEagerly` (`run_tools_eagerly` in Python) off if any tool has side effects, since a complete call can execute before the turn stops.

**Comment 4: threads.** Where message threads are available, the runner defaults to using one, and some streams there end with an API error on a schema mismatch. The runner can also operate without a thread.